**Worked Example: Halloween Keywords and a Dated Tag Change With Seasonal Planner for Etsy**

Consider a seller with an Etsy shop that offers candles. The seller has added Seasonal Planner for Etsy, a plugin from the Claude marketplace whose purpose is seasonal listing planning. It covers the timing of preparation for US holidays such as Christmas, Valentine's Day, Mother's Day and Halloween, the matching of a seller's listings to those holidays, and the tags to change before and after. Along with its skills, the plugin includes a connector called Makebox that connects to mcp.makebox.ai.

The seller's first request is for Halloween keywords for a candle. Requests of this kind call for the season-keywords skill, which finds Etsy keywords for a holiday or season that fit a given product. If the seller is signed in, the keywords come with estimated searches. Had the seller asked about Christmas, Valentine's Day or Mother's Day, the same skill would apply.

Next, the seller decides that the Halloween tags should not appear yet and names a later day for them to go live. The schedule-season-change skill handles this by scheduling the seasonal tag changes to go to the Etsy listings on the chosen day.

Some days afterward, the seller cannot remember what was set up and asks what is planned. Showing what is scheduled is another function of schedule-season-change. If the seller then has a change of mind about the Halloween tags, that skill can also cancel the scheduled change.